Every row in the version list of a moving company's quote-builder plugin has shown the same "unavailable" scan reason for forty minutes. The developer's instinct is to push the files again to shake something loose.

Claude Platform's Plugins API calls for waiting here. While all scanned versions read `scan_unavailable` (written with hyphens for requests that send the `ce-plugins-2026-09-01` beta), content scan results might still be unavailable, so do not upload. Keep rereading the version every few minutes and listing the plugin's versions, acting on any different result, up to a limit you choose, such as 1 hour.

At that limit, the plugin's history decides. If no version has ever had a `pass` or `warn` scan, get a new scan, either by uploading the same files where the API allows it or by retrying in claude.ai. Otherwise, try again later.